Compelled statements in a public-sector investigation carry special use-immunity consequences, which alter how interviews must be conducted and documented. A matter therefore gets flagged for Garrity research when the company is a government entity, a public university, a state or municipal agency, or otherwise acts under color of state law. The check and its rationale are part of the intake questions in the internal-investigation skill, from the employment-legal plugin in Anthropic's claude-for-legal repository.